# `OpenTelemetry tracing is on`

`OpenTelemetry tracing is on` is a reason Claude Code gives for starting without Code Mode, the experimental feature in which Claude makes tool calls from JavaScript it writes. To keep traces on, update Claude Code to meet Code Mode's telemetry settings requirement. To stay on your version, and only if you can work without traces, unset three variables and start a new session:

```bash
unset CLAUDE_CODE_ENHANCED_TELEMETRY_BETA
unset ENABLE_ENHANCED_TELEMETRY_BETA
unset ENABLE_BETA_TRACING_DETAILED
```